**Before and after: sharpening the quote turn in a Claude chatbot outline**

The chatbot in Anthropic's "Customer support agent" guide answers product questions, stays on topic and generates car insurance quotes through tool use, meaning that Claude requests an external tool and works with the tool's response. A first planning outline often compresses the quoting job into one line.

*Before:* "Customer wants a quote. Claude gives one."

That line hides four steps: asking appropriate questions to determine quote eligibility, adapting the questions to the customer's responses, submitting the collected information to the quote generation API, and presenting the provided quote. It also says nothing about how Claude should sound.

*After* (the wording is illustrative):

- Customer: "Can I get a price for my new car?"
- Claude: "Happy to help. What make and model is it?" (eligibility question)
- Customer: "It's an electric hatchback I share with my partner."
- Claude: "Thanks. Should both of you be covered?" (question adapted to the answer)
- Claude requests the quote generation API tool with the collected details. (submission)
- Claude: "Here is your quote, based on what you told me." (presentation)

Writing the actual words gives the team a sense of the ideal tone, response length and level of detail. Here the replies are short and friendly. That choice can be carried into the build, since Claude can be instructed to represent a brand's tone and values consistently, whereas human agents might vary in style. Consistency matters across a high volume of similar questions, which Claude can handle efficiently while human agents take more complex issues.

To see where the chat could branch on a user's request, such as an off-topic question during quoting, some customers find an interaction flowchart helpful.